The `compliance-check` skill in Anthropic's Legal Productivity Plugin lists five common touchpoints where in-house legal teams meet GDPR, the General Data Protection Regulation. They review vendor DPAs (data processing agreements) for GDPR compliance, advise product teams on privacy by design requirements, respond to supervisory authority inquiries, manage cross-border data transfer mechanisms, and review consent mechanisms and privacy notices.